Before each season, a youth soccer league's agent opens every link in the volunteer handbook to find dead ones. One link pointed to a field-rental site, and simply opening it recorded a reservation request under the league's name.

The developer had treated fetching as harmless. In a Claude Managed Agents (beta) sandbox with `unrestricted` networking, the mode that opens any host outside a general safety blocklist, it is not always so. Some sites change data in response to a request that does no more than fetch a URL. The agent also acts on the developer's behalf, which means its requests can create accounts and records on a site, or break that site's terms of service.

Where the handbook's sites are known, `limited` networking with those hosts in `allowed_hosts` reduces the risk. Otherwise, the `bash` tool's permission policy can be set to `always_ask` or `auto`.